Twenty idle minutes between customers is longer than a default Claude API prompt cache entry lasts, even when the entry was written in advance by a pre-warm request with `max_tokens: 0`. The next customer then waits for a cold cache write. Warmed entries get no extra lifetime and follow the same time to live (TTL) as any other entry. A service with such gaps has two remedies. It can resend the warm-up so that no more than 5 minutes pass between calls, or it can move to the longer option, `ttl: "1h"`, which outlasts a twenty-minute pause. Neither is needed while requests arrive within the TTL of each other.